**A query with the wrong company suffix**

A question that wrote "LLC" where the contract says "Inc." still reached the right agreement in the Claude Cookbook guide "Summarization with Claude". Of three subleases, `doc1` received a relevance score of 8.0, while `doc2` and `doc3` each received 0.0 from the summary ranking, which the code assigns to `claude-haiku-5-5`. The extraction output, assigned to `claude-sonnet-5-5`, flagged the mismatch and identified the sublessor as "Apex Innovations, Inc." The query behind this Summary Indexed Documents run was "What contract is for the sublessor Apex Innovations, LLC?"